Claude Platform on AWS brings the whole Anthropic platform to an AWS account, including the Messages API, Agent Skills, code execution and beta features. New features typically reach it on the same day that they reach the first-party Claude API, although some feature limitations apply. Amazon Bedrock keeps a different pace: both of its offerings, `bedrock-mantle` and `bedrock-runtime`, follow the Amazon Bedrock release schedule.